A new connect token for a Helm install of a Claude Enterprise MCP tunnel goes into a fresh, timestamp-named Secret when the install is pointed at the correct tunnel. The token is read with `read -rs TOKEN` and piped to `kubectl` through standard input:

```bash
(
  printf 'Connect token: '; read -rs TOKEN; echo
  [ -n "$TOKEN" ] && printf %s "$TOKEN" |
    kubectl -n mcp-tunnel create secret generic "tunnel-connect-$(date +%Y%m%d%H%M)" \
      --from-file=connect-token=/dev/stdin
)
```

Replace `mcp-tunnel` if the install is named differently. The install switches over through `tunnel.connectTokenSecret`: note its old value before creating the Secret, then set it to the name in the `kubectl` output.